**Gap-filled audio recording for Zoom RTMS**

Gap-filled audio recording is the technique the partner-built Zoom plugin (anthropics/knowledge-work-plugins) shows in its RTMS manual WebSocket example for continuous playback. The handler remembers the last `msg.timestamp` for each stream. If the gap reaches 500 ms or more, it writes `Math.floor(gap / 20)` silent frames of 640 bytes, each 20 ms at 16kHz mono, and then writes the base64-decoded audio.

```javascript
function handleAudioData(msg, streamId) {
  const now = msg.timestamp;
  const last = lastTimestamps.get(streamId) || now;
  const gap = now - last;

  if (gap >= 500) {
    const silentFrames = Math.floor(gap / 20);
    for (let i = 0; i < silentFrames; i++) {
      writeToFile(Buffer.alloc(640));
    }
  }

  lastTimestamps.set(streamId, now);
  writeToFile(Buffer.from(msg.content, 'base64'));
}
```